A bakery wholesaler's checklist for new S3 buckets asks four yes-or-no questions: versioning, public access, ACLs, and Object Lock. The developer of its Claude ordering assistant has to fill it in for the bucket that will hold the workspace's safety data.

For customer-owned storage in Enterprise Frontier Safeguards (EFS, in beta), the setup file determines the answers. Versioning is on. Public access is blocked. ACLs are off, through `BucketOwnerEnforced`. S3 Object Lock is off. The bucket also gets default encryption with its KMS key.

One note belongs in the checklist's comments box: don't use this same bucket for Enterprise Frontier Safeguards on Amazon Bedrock.